A Claude user who needs information on biopharma catalysts, drug pipelines, trials or deals, together with primary sources that can be cited, will find a plugin aimed at that work in the Claude marketplace. The plugin is called Maven Bio, and its own listing is where that scope is described: the four biopharma topics, plus the citable primary sources behind them.